**Q: Our ERP has a well-documented API. I assume Claude for Manufacturing's custom-connector skill will go straight to writing a wrapper for it?**

No. An API wrapper is Tier 3 on the skill's seven-tier access ladder, its ranked list of ways to reach a plant system, and two rungs come first: a vendor MCP (Model Context Protocol) server, then a community one. The skill tells Claude to work down the ladder in order, stop at the highest rung that works, and tell the customer what they gave up by not being one rung higher. Claude must never skip a rung without saying why. The ladder names your scenario directly: "we built a custom API wrapper" is the wrong answer when a vendor MCP existed and nobody looked.